**Q: I assumed whiteboards and real-time media streams hang off `getMediaStream()` in the Zoom Video SDK for Web, since they sound like media. Is that where they are?**

No. In the Zoom plugin's navigation guide they are separate feature clients, fetched directly from `client`, the `VideoClient`. `client.getWhiteboardClient()` offers `startWhiteboard(options?)` and `stopWhiteboard()`. `client.getRealTimeMediaStreamsClient()` offers `startRealTimeMediaStream()` and `stopRealTimeMediaStream()`; note that the getter says "Streams" while the methods say "Stream". Two more clients are reached the same way. `client.getBroadcastStreamingClient()` offers `startBroadcast()` and `stopBroadcast()`, and `client.getLoggerClient(options?)` offers `log(...)` and `setLogLevel(level)`, both of which return `void`.